Gareth, a cloud administrator at an insurance firm, is asked to pull the history of an agent session running on Claude Platform on AWS. He holds an AWS access key, a secret and a session token, but no Anthropic API key, and wonders whether he must request one.

He can use what he has. On Claude Platform on AWS, the request to List Events, the Claude Managed Agents beta endpoint for a session's events, authenticates with SigV4, AWS's request-signing scheme:

```bash
curl https://aws-external-anthropic.$AWS_REGION.api.aws/v1/sessions/$SESSION_ID/events \
    -H 'anthropic-version: 2026-10-21' \
    -H 'anthropic-beta: managed-agents-2026-04-01' \
    --aws-sigv4 "aws:amz:$AWS_REGION:aws-external-anthropic" \
    --user "$AWS_ACCESS_KEY_ID:$AWS_SECRET_ACCESS_KEY" \
    -H "x-amz-security-token: $AWS_SESSION_TOKEN" \
    -H "anthropic-workspace-id: $ANTHROPIC_AWS_WORKSPACE_ID"
```

The service name in the `--aws-sigv4` string is `aws-external-anthropic`. The key and secret go in `--user`, joined by a colon, and the session token goes in the `x-amz-security-token` header.